**How users authenticate in the developer portal**

**How users authenticate** is a section of the Authentication step in the Claude Connectors Directory developer portal. Under **Authentication requirement**, the connector author chooses whether users must sign in. Under **Authentication methods**, the author chooses how they sign in. The option **Required when the server asks** is for an MCP server that starts without sign-in and where only some tools need it.